**Q: My desktop backend can technically zoom, but I don't want Claude using it. Can I hide a single tool from the computer toolset in the Python SDK?**

Yes. The Anthropic Python SDK's computer toolset (`computer_toolset_20260801`, which you implement by subclassing the beta class `BetaAbstractComputerToolset20260801`) accepts a `configs` option in its constructor. Key it by tool name and set `enabled` to `False`:

```py
# MyDesktop is your subclass; confirm is your approval callback
desktop = MyDesktop(backend, confirm=confirm, configs={"zoom": {"enabled": False}})
```

That switches off `zoom` while your other desktop tools stay available to the model. Your subclass has to pass the option through to `super().__init__(**options)`. A tool that your subclass never overrides is already sent to the API as `enabled: false`, unless you override `execute`, which marks every tool as served.